**Q: I assumed the permissions screen in Claude Code for VS Code lets me delete any rule it lists. Why can't I change the ones my organization set?**

The **Permissions** entry displays more than it can edit. In the Claude Code VS Code extension (v2.1.269 or later), you reach it by typing `/` in the prompt box to open the command menu. It shows the session's Allow, Ask and Deny permission rules.

Adding or removing rules works for your user, project or local settings. Rules from other sources can't be edited there. Managed settings, which set Claude Code settings for an organization, are one such source, and approvals made for this session only are another.